**Dumb question maybe: my teammate's script hits `/v1/skills` on Claude Platform in two places, once to add a skill and once to print them. Same URL? Is one of those a bug?**

Both calls can be correct, because the HTTP method decides what happens. `/v1/skills` is the collection path of the Skills API, and it accepts two methods:

| Method | Path | Operation |
|---|---|---|
| `POST` | `/v1/skills` | Create Skill |
| `GET` | `/v1/skills` | List Skills |

Check the method on each line of the script. The step that adds a skill should send `POST`, and the step that prints skills should send `GET`. If a `POST` there was meant to add a version to an existing skill, it belongs on `/v1/skills/{id}/versions` instead.